**Worked Example: Matching a Sales Day to the Zoho Bigin Connector**

The Zoho Bigin connector for Claude, listed in the Claude marketplace as Bigin by Zoho CRM, is described in its listing as supporting day-to-day sales and CRM (customer relationship management) workflows through natural language. The listing says users can manage customer relationships and their sales pipeline, meaning their deals in progress, directly through AI. The illustrative requests below show how one salesperson's day lines up with the uses the listing names.

1. **"Find what we have on this customer."** This falls under searching and retrieving customer information.
2. **"Add the person I just met as a new contact."** Creating customer records is a listed use, and contacts are among the things the connector can help manage, along with companies, deals and pipelines.
3. **"Correct the details on that record."** Updating customer records covers this request.
4. **"What stage is this deal in?"** The listing includes tracking deal stages and sales activities.
5. **"Save a note about the call and set a follow-up."** Managing tasks, notes and follow-ups is the matching use.
6. **"Update the deal so the pipeline reflects today's progress."** This corresponds to updating sales records and keeping pipeline data current.

Alongside these uses, the listing names the tools that the connector exposes. There are four of them: `ZohoMCP_listTools`, `ZohoMCP_getSchema`, `ZohoMCP_getFeatures` and `ZohoMCP_executeTool`.